`shared.reflect_prompt` is where Anthropic's `k12-lesson-differentiation` skill stores the open-ended or reflective prompt that closes each English language arts student material. Rule R5 makes the prompt mandatory on all three tiers. One example reads, "What was the hardest part of your writing? What would you change?" The teacher plan must also name the prompt in each tier's **Worksheet tasks** line, because a printed task that the plan never mentions is a failure.